A nonprofit's grant-writing agents get calls from staff who log in with Google and from automated jobs in GitHub Actions. A volunteer developer suggests admitting anyone whose email address ends in the organization's domain.

Matching on `email` is unsafe for single sign-on on a self-hosted Claude Managed Agents server, because a personal account can carry a company address. Google and GitHub Actions each sign tokens for all their customers under one issuer URL, so `groups_claim` in each `auth.issuers` entry must name a claim whose values only the nonprofit's callers hold.

For GitHub Actions, a suitable claim is:

```yaml
groups_claim: repository_owner_id
```

Google's tokens contain no groups, so the Google entry uses the subject:

```yaml
groups_claim: sub
```

Each permitted value then goes under `roles` as a quoted `group` with no `*` or `?`. Every other `roles` entry is deleted, and `default_role` stays unset.